**Before I build on Managed Agents webhooks: release stage, beta header, data retention. Quick rundown?**

Webhooks for Claude Managed Agents are in beta on two platforms, the Claude API and Claude Platform on AWS. The beta header is `managed-agents-2026-04-01`.

On retention, the feature is not eligible for zero data retention (ZDR). The one exception is self-hosted Managed Agents under Legacy ZDR. Keep in mind that a session is a stateful resource: its transcript stays stored until you delete it. A webhook reporting that a session went idle or terminated doesn't change that, so if you want old transcripts gone, your code has to delete them.